The HIPAA-ready Enterprise plan restricts two parts of Inference hooks, the Claude Enterprise feature that holds content for an AI security server's verdict. Organizations on it can't use the file settings (file checks are in beta), which aren't displayed for them, and they can't turn off **Check prompts and tool calls**. A few other organization types have the same limits. Moving to this plan removes an organization's existing file checks, and the settings page gives no notice of the loss.